# Five mistaken beliefs about tool calls in the Claude Messages API

The `tool_choice` parameter sets whether Claude may call tools, and its `auto` option leaves the decision to the model. The corrections below use Claude Sonnet 5.5 running with `auto`.

**"Naming a tool in the prompt guarantees the call."** A `user` message such as `What's the weather like in London? Use the get_weather tool in your response.` is the way to request a specific tool without forcing it. Claude Sonnet 5.5 may still answer on its own, so inspect the response for a `tool_use` block.

**"The tool call is always the first content block."** Claude Sonnet 5.5 often remarks on its plan beforehand. The `content` array can then hold a `text` block, followed by the `tool_use` block with its `id`, `name` and `input`.

**"That opening remark is a dependable signal to match on."** System prompts and `<examples>` in prompts can guide its style and content, yet phrasing differs between responses. Treat it as ordinary assistant text, with no assumptions about formatting.

**"Schema-valid inputs or fixed JSON require a forced call."** Two other features serve these goals under `auto`. Strict tool use is for tool inputs that match your schema, and structured outputs is for a response in a fixed JSON shape. This matters on Claude Sonnet 5.5, which returns a 400 error for the forcing types `any` and `tool`.

**"Switching `tool_choice` clears everything in the prompt cache."** With prompt caching, a different `tool_choice` from one request to the next invalidates the cached messages only. The system prompt and the tool definitions remain cached.